**Q: I thought Claude Code only checked a marketplace's name when you add it. Mine was accepted long ago, so why did it and all its plugins stop loading as "untrusted"?**

That was the behavior before v2.1.205. Those versions checked the name only at the moment you added the marketplace (the catalog your plugins install from), so an entry registered before its name became reserved kept loading.

From v2.1.205 on, Claude Code re-checks names reserved for official Anthropic marketplaces every time a marketplace loads or refreshes. When a marketplace has a reserved name and its registered source isn't an `anthropics` GitHub repository, it stops loading, and so do the plugins installed from it. Running `claude plugin marketplace update <name>` in your shell prints `Marketplace "<name>" is registered from an untrusted source`.